A freelance developer has agreed to add live video rooms to a tutoring company's Mac desktop app. She knows the client wants Zoom underneath, but she doesn't know where the setup guide lives or where to look up individual classes.

The Zoom plugin, a partner-built Claude plugin in the GitHub repository anthropics/knowledge-work-plugins, answers this in the macOS reference map of its video-sdk skill. That map gives two documentation anchors for the Zoom Video SDK on macOS:

- Integration docs: https://developers.zoom.us/docs/video-sdk/macos/
- API class index: https://marketplacefront.zoom.us/sdk/custom/macos/annotated.html

She opens the first link for integration guidance and the second when she needs to find a particular class. The two sit on different hosts, developers.zoom.us for the integration docs and marketplacefront.zoom.us for the class index, so she bookmarks both.